**I'm new to this and my team keeps its content in Sanity. Am I right that the Sanity plugin for Claude helps with writing content too, and isn't limited to looking things up?**

Yes, authoring is covered. The Sanity plugin's listing in the Claude marketplace gives four areas of use. The first is content work in both directions: you can query Sanity content and you can author it. The second concerns GROQ queries, which the plugin is used to build and also to optimize. Schema design is the third area, and setting up Visual Editing is the fourth. For your team, that means the plugin's stated uses run from retrieving and writing content to query, schema and Visual Editing setup tasks.